**Questions and answers: where the rulebook lost in the toml migration**

*Which report is this?* It is the run1-toml difference report in Anthropic's code-migration-kit-with-claude-code repository, which judged a rulebook-based TypeScript translation (A) of toml 0.10.2's `encoder.py` against a scratch baseline (B).

*Were the rulebook's rules wrong?* The report said no. It called the wins real, with rows 5, 7 and 10 decisive and evidence-backed, though four of nine rested on the S0 posture ("translating, not improving") and not on a written rule. The problem was silence: 8 distinct unanswered questions, and a queue of 10 proposed amendments to the rulebook and inventory.

*Where did B win or both lose?* Both native-right rows and the both-wrong row landed on questions the rulebook never answered. Two silences, float formatting and index semantics, let observable parity defects into A.

*What was the float gap?* Python's `str(float)` is not `String(number)`. Amendment 3 proposed an S2 row requiring `nan`, `inf` and `-inf` for non-finite values, a closed-form match to Python and TOML with no TODO allowed, and listing exponent differences like `1e-05` vs `0.00001` as accepted-with-marker.

*What was the index gap?* Python raises IndexError past the end of a sequence, and JavaScript returns `undefined`. A shipped `"01xundefined"` with zero flags. Amendment 2 would require any index or `.at()` access that can raise in Python to get an explicit bounds check that throws, or a marker.

*And the other native-right row?* A's exclusion-list `isTable` recursed into class instances. Amendment 6 proposed `Object.getPrototypeOf(v) === Object.prototype || proto === null`, described as the faithful image of `isinstance(x, dict)`, along with a home module the inventory had never assigned.